**We expect thousands of users. Does that mean thousands of agents in Claude Managed Agents, one made per incoming request from our Java backend?**

No. Agents are persistent: you create one once and refer to it by ID from then on. A single agent ID can back many sessions, so traffic adds sessions, while the agent is reused.

In the Anthropic Java SDK the pattern has two parts. First, call `client.beta().agents().create` and save the ID it returns, which you read with `agent.id()`. Second, supply that saved ID to every `client.beta().sessions().create` call through `.agent(...)`. Keep `agents().create` out of the request path entirely. The recommended alternative to creating the agent in code is a version-controlled definition file synced with `ant apply`.